Every quarter, an IT administrator named Tomasz compares a spreadsheet of staff against the people in his company's Anthropic organization, one row at a time. He wants a Node script that pulls the roster, looks up individuals and edits their records.

The beta `client.beta.organization.users` resource in the Anthropic TypeScript SDK handles all three jobs. `list` returns a page of users, typed `BetaOrganizationUsersPage`. `retrieve` and `update` act on one person, identified by user ID, and each returns a `BetaOrganizationUser`. Note that `retrieve` takes only the ID, with no parameter object.

```ts
// client: the SDK client; params: the request parameters
// GET /v1/organizations/users
const page = await client.beta.organization.users.list({ ...params });

// GET /v1/organizations/users/{user_id}
const user = await client.beta.organization.users.retrieve(userID);

// POST /v1/organizations/users/{user_id}
const updated = await client.beta.organization.users.update(userID, { ...params });
```

Tomasz starts with `list` for the comparison and calls `update` for records that need changing.